**A slow tool blocks the conversation: which feature helps?**

An agent starts a deploy, the tool takes minutes, and the person chatting with the agent can't get a question answered before the tool returns. In Claude Managed Agents, the remedy is to have the agent issue tool calls from short scripts of its own writing, which leaves it free to continue working and reply in the meantime. This capability is called async tools. It is a beta feature, and its header is `managed-agents-2026-04-01`.